Two identical strings stare back at a developer for a podcast hosting platform: the fingerprint she noted before the change and the one she printed after it. She has been replacing the certificate authority (CA) that setup created for a Claude Enterprise MCP tunnel, and matching fingerprints mean the CA hasn't changed. She must revoke nothing. She rechecks the procedure's conditions (on Helm: `tunnel.domain` is set, `certificates` has only `setupTokenSecret` naming the `tunnel-setup` Secret, and `setup.skip` isn't `true`) and begins again at **Delete the stored CA**.

Once the fingerprints differ, she waits. On Helm, no old pod may remain; on Docker Compose, every added host needs the new server certificate. After that she tests the tunnel with a tool call.